A Claude Console Developer API key, when used to authenticate Claude Code, keeps that session out of Compliance API session transcripts. Running Claude Code through a third-party cloud platform has the same effect, and this covers Amazon Bedrock, Google Cloud, and Microsoft Foundry. The local session endpoints return Claude Code sessions that users run on their machines while signed in with a Claude Enterprise account.